**Worked example: an open-ended finance request on Claude Fable 5**

An analyst sends Claude Fable 5 a loosely defined job: here are dashboard screenshots and a quarterly spreadsheet, work out what to examine next, and prepare slides. Several improvements over Claude Opus 4.8 apply.

The request has multiple threads and leaves the next steps to the model, a situation in which Claude Fable 5 performs well. The screenshots are detailed, and Claude Fable 5 reads such images with substantially higher accuracy, frequently in fewer output tokens. One capture is blurry; the model is trained to deal with blurry, flipped, or noisy images by using bash and crop tools. The deliverables fall under enterprise workflows, where Claude Fable 5 follows instructions, stays in scope, and produces financial analysis, spreadsheets, slides, and documents of professional grade.

Because the task is ambiguous, the developer wants to prevent overplanning and adds this instruction to the prompt:

```text
When you have enough information to act, act. Do not re-derive facts already established in the conversation, re-litigate a decision the user has already made, or narrate options you will not pursue in user-facing messages. If you are weighing a choice, give a recommendation, not an exhaustive survey. This does not apply to thinking blocks.
```

Applied to this job, the instruction asks Claude Fable 5 to begin once it knows enough, to leave the analyst's settled decisions alone, and to recommend one line of analysis instead of cataloguing them all. The last sentence exempts thinking blocks, so the limit falls on what the analyst reads.